# Choosing between `api_key_ids[]` and `actor_ids[]`

Claude Console organizations that use the Usage and Cost Analytics API (beta) can pass an API key ID to two different filters. The results can differ, because one filter asks which key authenticated a request and the other asks who the request is attributed to, which the API calls the `actor`.

**"What went through this key?"** Use `api_key_ids[]=apikey_...`. It matches each request that the key authenticated, regardless of who gets the attribution.

**"What is attributed to the key itself?"** Use `actor_ids[]=apikey_...`. It matches only requests whose actor is that key.

The key's type determines which filter finds its traffic. A personal key or service account key acts as the user or service account it is linked to. That identity appears as `actor`, and the key's ID appears in `api_key_id`, so `api_key_ids[]` is the filter that takes the key's ID. A workspace key (legacy) has no linked identity. The key itself is the `actor`, and `api_key_id` carries its ID too.

**"What went through this key or through no key at all?"** Add an empty entry to the key filter:

```text
api_key_ids[]=apikey_01Rj2N8SVvo6BePZj99NhmiT&api_key_ids[]=
```

This works because values within one filter are joined with OR. Separate filters are joined with AND, so adding a model narrows both kinds of traffic to that model:

```text
api_key_ids[]=apikey_01Rj2N8SVvo6BePZj99NhmiT&api_key_ids[]=&models[]=claude-opus-5-6
```

In a query string, write the bracketed filter name once per value. A single filter holds up to 100 values.